After getting a written summary and a spreadsheet, the owner of a physical therapy clinic wonders whether he will also get something presentable, and in what format. He once set a preference during setup and doesn't want to repeat it.

In Anthropic's Small Business plugin, the report-builder skill delivers a third piece after the chat summary and the XLSX workbook: a report page. Its format comes from the `Output preference` stored in the owner's `## Business context` block, a shared style rule kept in `../../shared/artifact-style.md`. The skill tells Claude to check that setting and never to default to a markdown file.

The page is additive. It never replaces the chat summary or the workbook, so the clinic owner receives all three, with the page in whichever format his stored preference names.